# Code Review: A Prompt Change for Claude Without an Eval Run

**Change under review (Python).** The original prompt:

```python
prompt = f"""
Please answer the user's question:

{question}
"""
```

The proposed prompt:

```python
prompt = f"""
Please answer the user's question:

{question}

Answer the question with ample detail
"""
```

**Reviewer:** The structure is good. Keeping the prompt as an f-string with a `{question}` placeholder lets us drop every question from our test dataset into either version. My concern is the description, which says the new version "reads better". That tells us the two prompts differ. It does not tell us that the new one gets better responses from Claude.

**Author:** Doesn't the extra instruction obviously help?

**Reviewer:** It may. We can't call either version effective until it has been evaluated objectively. Treat the original as the baseline: run the dataset through Claude with it, have a grader score the responses, and record the average. Once that baseline score exists, apply your edit and repeat the entire process, not only part of it.

**Author:** What would a passing result look like?

**Reviewer:** Claude Academy uses this exact edit as an illustration. There, prompt v1 averages 7.66, and prompt v2, which appends "Answer the question with ample detail" after the placeholder, averages 8.7. The higher number is what indicates that the added guidance helped. Those figures are hypothetical and tied to no specific Claude model, so we need scores from our own dataset.

**Resolution:** Changes requested. Attach the average score for both versions, so that the merge rests on evidence of a real improvement instead of a guess.